**Working out which surface's SSO requirement changed**

To tell whether a verified domain's single sign-on requirement changed on claude.ai, on the Console, or on both, compare the before and after booleans in the Claude Compliance API record. For claude.ai, the earlier state is `previous_claudeai_sso_enforced` and the later state is `claudeai_sso_enforced`. For the Console, the pair is `previous_console_sso_enforced` and `console_sso_enforced`. All four fields belong to the `org_domain_sso_enforcement_updated` activity in the feed at `GET /v1/compliance/activities`, and none of them is optional.